**Shortest link to get to my list of Claude Code sessions on my phone?**

Use this one:

```
claude://code
```

In the Claude mobile app on iOS or Android, `claude://code` opens the Code tab and shows the session list. It takes you to the list of your Claude Code sessions rather than to a particular session or to the composer for a new one; those have their own links, `claude://code/{session-id}` and `claude://code/new`. You can trigger the link from a shortcut, another app, or a web page. Your account must have Claude Code access, because these links won't work without it.